**PATH lookup in Claude Code on Windows**

PATH lookup for the programs Claude Code starts itself on Windows, such as git, changed in version 2.1.321 (November 9, 2026). Claude Code began skipping three kinds of location: relative PATH entries, UNC PATH entries, and links onto a network share. The same release made it pick up PATH changes that come from settings.